# Review: a change to a Claude Desktop managed configuration

An administrator proposed a change with a JSON addition (the form for non-MDM or Bootstrap configuration) and two edits to existing key names. The fleet includes Linux computers, some of them on versions before 19.28495.0.

```json
{
  "workspace": {
    "strictPluginOnlyCustomization": ["mcp"]
  },
  "codeSurface": {
    "codeModeWithSandboxEnabled": true
  }
}
```

```text
rename: coworkEgressAllowedHosts -> allowedEgressHosts
keep:   chatAdvancedFileAnalysisEnabled
```

**`strictPluginOnlyCustomization`: shape is correct.** The type is `enum[]`, so the array is right. The key blocks MCP servers from users' and repositories' Claude Code files. It first shipped in v19.56994.1 (2026-12-22, also covering 19.56994.0).

**`codeModeWithSandboxEnabled`: shape is correct.** This boolean belongs under `codeSurface` and allows Code Mode where the sandbox is required. Version 19.39161.1 (2026-12-17, also covering 19.39161.0) added it.

**The rename: hold it.** Version 19.56994.1 began showing `allowedEgressHosts` in the settings reference, the policy templates, and the Setup window's macOS and Windows exports. Both names work from 19.28495.0 on. Earlier versions read only the old name, and on Linux they can refuse a whole settings file that holds a new one. The same applies to three other pairs: `taskSessionRetentionDays` (old `coworkSessionRetentionDays`), `workspaceVmDiskSizeGB` (old `coworkVmDiskSizeGB`), and `workspaceVmIpv6Enabled` (old `coworkVmIpv6Enabled`). Keep the old names until the older computers are updated.

**`chatAdvancedFileAnalysisEnabled`: replace it.** Version 19.56994.1 removed this setting as a breaking change, and `desktopHome` is the setting to use instead. Versions from 4.16336.0 on have ignored the removed key since December 17, 2026.